Bedrock client constructors, written `AnthropicBedrock(` or `AsyncAnthropicBedrock(`, are reviewed one by one when upgrading the `anthropic` Python SDK from 0.x to 1.x. The reason is the old region fallback, which a client built under 0.x may rely on. These searches list the constructors:

```
rg -n -F "AnthropicBedrock("
rg -n -F "AsyncAnthropicBedrock("
```